`BaseAgentConfig`, defined in `commerce_common/config.py` of Anthropic's anthropics/commerce-agents repository, carries two model fields. The field `model` names the model that runs the turn loop, in which the model reads the cached prompt, calls tools, and ends with text plus presentation calls. The field `memory_model` names the model that runs the post-turn extraction.